# Threat model worksheet for self-hosted Claude Managed Agents

This worksheet considers four positions from which someone could get more than intended out of a self-hosted Claude Managed Agents deployment, in which you run the server, database, and sandboxes.

**1. A laptop on the Docker host's local network.** The Docker Compose stack publishes port 8400 on loopback, `127.0.0.1`. Certain Docker Engine releases before 28.3.3 let local network machines reach loopback-published ports. *Control:* run 28.3.3 or later, and check whether `CMA_PUBLISH_ADDRESS` in `.env` moves the port to another address.

**2. An unrelated pod in the Kubernetes cluster.** When the server Helm chart turns on Prometheus metrics, each server pod listens on port 9464 and asks for no credential. Anything with a route to a pod's address can reach the endpoint. *Control:* a NetworkPolicy that blocks the traffic. By comparison, setting `OTEL_METRICS_EXPORTER` to `prometheus` with no address keeps the endpoint on `localhost:9464`.

**3. Code that an agent runs.** Roles govern only requests made with a caller's own token. Code in a sandbox can call the server with whichever credential the sandbox holds. An environment key there would let it read events and post tool results in every session of that environment. *Control:* a sandbox for each session, with the environment key outside it. The getting-started stack and the Kubernetes stack are built this way.

**4. A reader of a session.** An MCP server may write an access token into a tool result or another answer, and the Managed Agents server doesn't always remove it. The token stays in session history, visible to anyone who can read the session. It also reaches workers (the programs that run the agent's tools), the inference provider, the database, and database backups.